**A bug fix that changes an exception type**

Suppose a bug fix in the Anthropic SDK for Python makes the SDK raise a different exception type. Users can see that difference, and CLAUDE.md in anthropics/anthropic-sdk-python cites it as an instance of a user-visible change. The fact that the change repairs a bug does not alter how it is treated. Like any other change that users can observe, it gets a changelog note.